**Default OAuth callback URL of the MCP Inspector TUI**

`http://127.0.0.1:6276/oauth/callback` is the default address of the OAuth callback listener in the MCP Inspector TUI, the Inspector's terminal interface. The port is deliberately fixed. A pre-registered (static) OAuth client, a Client ID Metadata Document (CIMD) and an enterprise-managed identity provider (IdP) all need a redirect URI that is known in advance. Register this URI once and it keeps working across sessions.

Warning: the redirect URI has to match the registered one exactly. An authorization server treats `localhost` and `127.0.0.1` as different URIs.